**Finding a listed batch's status and timestamps**

Someone who lists Message Batches on the Claude API to check on progress reads `processing_status`, which shows `"in_progress"` in the example response of List Message Batches (`GET /v1/messages/batches`, from the beta API reference). Times appear in `cancel_initiated_at`, `archived_at`, `expires_at`, `ended_at` and `created_at`. The same entry of the `data` array identifies the batch with an `id` like `msgbatch_013Zva2CMHLNnXjNJJKqJ2EF`, marks its `type` as `"message_batch"`, and includes `results_url` and `request_counts`.